How can one Claude Platform on AWS workspace refuse new batches and uploads without that rule applying to other workspaces? Put the workspace's ARN in the `Resource` field of an IAM Deny statement that names the two creation actions:

```json
{
  "Version": "2012-10-17",
  "Statement": [
    {
      "Effect": "Deny",
      "Action": [
        "aws-external-anthropic:CreateBatchInference",
        "aws-external-anthropic:CreateFile"
      ],
      "Resource": "arn:aws:aws-external-anthropic:us-west-2:123456789012:workspace/wrkspc_01AbCdEf23GhIj"
    }
  ]
}
```

This single statement is the feature lockdown for a workspace holding Zero Data Retention (ZDR) data. Only creation is covered; every other file or batch action needs its own entry in the Deny. Pair it with an Allow policy such as `AnthropicInferenceAccess`, since a Deny alone permits nothing.